**Reviewer's briefing: what the P&L and cash flow tabs of an initiating-coverage model should contain**

Anthropic's financial-services repository states that its agents draft analyst work product for review by a qualified professional. For someone reviewing an Excel model built under Task 2 (Financial Modeling) of the initiating-coverage skill in the equity-research plugin, the skill's templates set these expectations.

**Income Statement tab**

- Step 4 tells Claude to produce a full profit and loss statement (P&L) of 40-50 line items.
- Revenue should link to the Revenue Model tab, and cost of revenue should link to the COGS (cost of goods sold) breakdown.
- The ratio rows include year-over-year revenue growth, gross margin, EBITDA margin, EBIT margin, tax rate and net margin, each shown as a percentage.
- Share counts appear in millions on both a basic and a diluted basis, and earnings per share (EPS) is likewise given as Basic EPS and Diluted EPS.

**Cash Flow Statement tab**

- Investing activities consist of three rows: capital expenditures, acquisitions and other investing.
- Free Cash Flow (FCF) belongs between the investing and financing blocks. It comes straight after Cash from Investing and is paired with FCF Margin %.
- Financing activities show debt issuance and debt repayment as separate rows, followed by equity issuance, dividends paid and other financing.
- The statement finishes with net change in cash, then beginning cash, then ending cash.

A draft that reports only diluted EPS, or that places Free Cash Flow below the financing rows, departs from the skill's templates.